Ravi, a technical lead at a real estate agency, already understands how his WinForms video app moves frames to the screen. He needs a short briefing for a developer starting the WPF edition: what stays the same, and what changes?

According to the Zoom plugin's UI Integration Guide for Zoom Video SDK Windows, the WPF flow matches the WinForms flow apart from two places.

In the C# interop layer, the code receives a Bitmap from the C++/CLI wrapper around the native SDK. It converts that Bitmap to a `BitmapSource`, WPF's image type, either through a PNG stream or with a `WriteableBitmap`. It calls `Freeze()` to make the frame safe across threads, then fires a WPF-compatible event.

In `MainWindow`, on the UI thread, `OnPreviewVideoReceived` receives the `BitmapSource`, checks `Dispatcher.CheckAccess()` for thread safety, and sets `Image.Source` to the frame.